**Choosing where a Claude connector's server should run**

If the goal is to be usable from every Claude app, or to follow the recommendation for a listing in the directory, the server belongs on developer-hosted infrastructure that the internet can reach. That describes a remote MCP server, where MCP stands for Model Context Protocol. If the server is meant to execute on the user's machine, it is a local MCP server, and the way to package one for the Claude desktop app is a desktop extension built with MCPB.